Fatima, a junior developer at a travel company, already has Claude calling functions that she wrote by hand. A senior colleague suggests connecting to a server of ready-made tools, and she objects that it sounds like a second name for what she is already doing.

Her colleague means an MCP Server, part of Model Context Protocol (MCP), and treating it as identical to tool use is a common misconception. The two concepts are complementary but different. Tool use is about how Claude actually calls tools. An MCP Server provides pre-built tool schemas and functions for an outside service. What Fatima has today is tool use with tools that she wrote. If her server becomes an MCP Client connected to an MCP Server, Claude's calls are still tool use, but the schemas and functions come from the MCP Server.